**Q: My launcher script gets the session ID and work ID just fine from `ant beta:worker poll`, but `ANTHROPIC_WORK_SECRET` is empty. Is the poller broken?**

The poller is behaving as designed. In self-hosted Claude Managed Agents (beta), `ANTHROPIC_WORK_SECRET` holds the work item's secret for its session, and `ant beta:worker poll` does not set it. Setting that variable is your responsibility.

The confusion is understandable, since related variables do show up automatically. For a script named with `--on-work` (the flag that makes the poller call your script for each claimed work item), the poller sets `ANTHROPIC_SESSION_ID` and `ANTHROPIC_WORK_ID`, and passes on `ANTHROPIC_ENVIRONMENT_ID` and `ANTHROPIC_ENVIRONMENT_KEY`. The work secret is the one you must forward yourself.